Suppose agents will execute untrusted code for two groups that must stay separate, using Claude Managed Agents with tool execution on your own infrastructure. Give each group a workspace of its own and also a `self_hosted` environment of its own. Both units are split, so two boundaries mean two workspaces and two environments. This is the per-trust-boundary guidance for self-hosted sandboxes, and the operator is the one who applies it.